Client engagements at a market-research consultancy last about eight weeks. Each one gets a separate area in the firm's Claude organization, and a shared spreadsheet is meant to track which areas exist and which analysts belong to them. The spreadsheet has drifted, and finished engagements are still sitting open.

Those areas are workspaces, and Claude Platform has API operations for every step the spreadsheet tries to mirror. The firm's tooling can create a workspace when an engagement begins, list workspaces to see what exists at the moment, and archive a workspace when the engagement closes. The API also manages each workspace's members, which handles analysts joining and leaving a project.

The operations for creating, listing and archiving, along with member management, are documented at `https://platform.claude.com/docs/en/manage-claude/workspaces.md`.